A finance chief at a mid-sized company sees client demands growing and asks whether more work must always mean more hires. Anthropic's case study on Chronograph, a portfolio monitoring and analytics platform with 150+ employees, reports a different outcome. It says Chronograph handles more complex client needs and product development without traditional headcount scaling, which improves unit economics as the company grows. The case study also calls Chronograph's AI-first operating model with Claude a competitive advantage in client pitches, enabling faster turnaround times and more responsive service. Charlie Tafoya, Co-Founder and CEO, said, "Claude has changed what's possible for a company our size." He added that Claude's capabilities helped junior employees "ramp up and deliver impact beyond their traditional role boundaries."